**A leftover streaming header blocks a desktop assistant**

A developer builds a desktop helper that operates apps for the user and also drafts notes through a custom `save_note` tool. For that tool's streaming, every request has long included the `fine-grained-tool-streaming-2025-05-14` beta header. The developer has already switched to the `computer_toolset_20260801` toolset that Claude Sonnet 5.6 requires for computer use, yet requests still return a 400 error.

On Claude Sonnet 5.6, that header returns a 400 error when it is combined with the toolset. Remove `fine-grained-tool-streaming-2025-05-14` from the request. The replacement is a per-tool setting: set `eager_input_streaming: true` on each user-defined tool that needs it, meaning a tool that the application defines itself.

In this helper, the setting goes on the definition of `save_note`. Any other user-defined tool that relied on the header gets the same setting, and tools that don't need it stay as they are.